Each service of the replacement project must prove itself in its own log before you go further with an uninterrupted change to a Claude Enterprise MCP tunnel on Docker Compose. The shell variable `NEW` holds that project's name. Stage one waits five seconds and looks for `mcp-proxy listening`:

```bash
docker compose -p "$NEW" up -d mcp-proxy && sleep 5 && docker compose -p "$NEW" logs mcp-proxy
```

Stage two also waits five seconds, and it needs `relay authenticated` with no `at capacity` line:

```bash
docker compose -p "${NEW:?}" up -d && sleep 5 && docker compose -p "$NEW" logs tunnel-client
```

These stages are steps 2 and 3 of the no-gap change.